**Admin-managed or User-managed for a Zoom helpdesk bot?**

Admin-managed. When you build a Zoom app, its Basic Info page asks you to pick an app management type, and there are two. Admin-managed suits company-wide bots, notifications and helpdesk use. User-managed suits personal bots and tools for individual users, meaning apps specific to one user. The Team Chat setup guide in the Zoom plugin, part of Anthropic's `knowledge-work-plugins` repository, recommends Admin-managed for most chatbots, and a helpdesk bot is one of the use cases it lists under that type.